**PowerShell and Monitor commands with auto-allow**

PowerShell and Monitor are two of the tools, alongside Bash, through which Claude runs shell commands in Claude Code, and sandboxing covers all three. Auto-allow, which approves most sandboxed Bash commands with no prompt, does not extend the same treatment to the other two. Claude Code can still ask about or block sandboxed PowerShell commands, and it can do the same for some sandboxed Monitor commands.